During restarts, a garden center chain's Claude reviewer answers its first few requests with HTTP 500, on the developer's theory that the sender will simply come back a moment later. Nothing comes back.

The reviewer is an AI security server for Inference hooks (Claude Enterprise organizations only), and Anthropic's retry policy is narrow. There is exactly one retry, sent after 100ms, and only when the connection attempt fails. Once the server has responded, the exchange is never retried, so each 500 is a webhook failure settled by the organization's failure handling setting.

When the single retry does happen, it draws on the same timeout budget as the first attempt and carries the same `webhook-id` and the same signature. The developer can therefore key stored verdicts on `webhook-id` to deduplicate, and should have the server return HTTP 200 with a verdict whenever it responds.